A developer building a Zoom integration may need to know whether Zoom MCP suits a task at all, how to plan an AI workflow built on tool calls, or which responsibilities belong to MCP and which belong to the REST API. These three needs are the stated uses of one skill that designs Zoom MCP workflows for Claude. It ships with the Zoom plugin, a partner-built Claude plugin for planning, building, and debugging Zoom integrations in the anthropics/knowledge-work-plugins repository on GitHub, and it is named `design-mcp-workflow`.